The Mode 4 report of the closing-checklist skill, in Anthropic's claude-for-legal corporate-legal plugin, lists blocking items in tables with five columns: ID, Item, Due, Status and Days to due. The "Blocking and at risk" and "Blocking, on track" sections use the same table:

```markdown
| ID | Item | Due | Status | Days to due |
|---|---|---|---|---|
| [CP-XXX] | [item] | [date] | [status] | **[N]** |
```

At the end of the report, a Critical path line names the item or items that push the close date if they slip.